Setting up workplace memory for the first time begins with a scan of four kinds of material: the user's chat, calendar, email and documents. That scan extracts people and projects and begins the glossary, the file that decodes workplace shorthand. The memory-management skill of Anthropic's productivity plugin (anthropics/knowledge-work-plugins) calls this step bootstrapping, and the command that performs it is:

```
/productivity:start
```